**Q: How does a LlamaIndex router using Claude know what each of my engines is good for? Is there somewhere I explain that?**

You explain it in each tool's `description`. The Claude Cookbook RouterQueryEngine notebook (March 1, 2024) wraps every query engine with `QueryEngineTool.from_defaults` in Python. For the engine built from its vector index:

```python
from llama_index.core.tools.query_engine import QueryEngineTool

vector_query_engine = vector_index.as_query_engine()
vector_tool = QueryEngineTool.from_defaults(
    query_engine=vector_query_engine,
    description="Useful for retrieving specific context from Paul Graham essay on What I Worked On.",
)
```

The summary engine is wrapped the same way, with a description that begins "Useful for summarization questions". The text does inform the choice: running on Claude Opus 5.5, the router picked the summary tool for a summary request, and its logged reasoning cited that description.